Before agents on your own server can be checked for risks, confirm two things. First, look at the installed release of self-hosted Claude Managed Agents: it must be one that includes the risk detection feature, and a server upgrade is how you move to such a release. Second, look at your permissions in the console, since the role needed to turn the feature on is `admin`.